**Q: I'm new to the Compliance API. How can I tell when security scanning in Claude Code was switched on or off for our organization?**

Query the activity feed at `GET /v1/compliance/activities` for the type `claude_code_security_center_config_updated`. That activity is recorded when Claude Code Security Center scanning is enabled or disabled for an organization. Its boolean `enabled` field describes the state after the change: `true` means Security Center is now enabled, and `false` means it is not. An optional `environment_id` identifies the environment used for security scanning, and it can be missing or null. The `actor` field and the optional `created_at` field come with the activity as well.

```
GET /v1/compliance/activities?activity_types[]=claude_code_security_center_config_updated
```